Olena wants sandboxed commands in Claude Code to stay out of each engineer's home directory except for the projects folder. She listed the projects folder as readable and was surprised that neighbouring folders stayed readable too.

In Claude Code sandbox settings, `allowRead` is not a list of the only readable places. Its entries only re-allow paths that are otherwise denied, such as by a managed `denyRead` or by the list of credentials hidden by default. Listing a folder there doesn't deny anything else.

Olena pairs it with a deny entry in managed settings:

```json
{
  "sandbox": {
    "filesystem": {
      "allowManagedReadPathsOnly": true,
      "denyRead": ["~/"],
      "allowRead": ["~/projects"]
    }
  }
}
```

Here `denyRead` closes the home directory and `allowRead` reopens `~/projects` inside it. `allowManagedReadPathsOnly` is the lock for read paths, one of five `allowManaged*Only` locks that keep host-supplied settings close to restriction-only.